**Claude Code settings for members outside every ordered RBAC Group**

When an organization's Claude Code managed settings run in `rbac_groups` mode, a member who is in none of the RBAC Groups in `rbac_group_order` receives the default managed settings. An administrator defines or overwrites that default in the Claude beta API with `POST /v1/organizations/claude_code/managed_settings/rbac_group_default`, and clears it by sending `null` there. A `GET` on that path shows the current default. The two endpoints are Update and Get RBAC Group Default Claude Code Managed Settings.